**Matching several invoices or bills in one TRES session**

A user with several ERP invoices or bills to close against ledger transactions does not repeat the ERP connection check for each one. Claude is instructed to offer another round with the question "Match another transaction or invoice/bill? (y/n)". If the user agrees, the flow resumes at Step 2, where the input is identified, and reuses the ERP cached earlier in the session. If the user declines, Claude reports "Done. Closed {n} item(s) this session." This behaviour is defined in Step 7, Loop, of the `tres-invoice-bill-matching` skill in the TRES Finance plugin for Claude Code.